**Which path variables work in a plugin's MCP config, and where?**

*I'm writing a Claude Code plugin with one local server and one HTTP server. How do I avoid hard-coding directories?*

Claude Code resolves three placeholders in a plugin's MCP (Model Context Protocol) server configuration:

- `${CLAUDE_PLUGIN_ROOT}` is the plugin's installation directory.
- `${CLAUDE_PLUGIN_DATA}` is the plugin's persistent state directory.
- `${CLAUDE_PROJECT_DIR}` is the stable project root.

The fields that get substitution depend on the transport. For `stdio` servers, it applies to `command`, `args`, and `env`. For `http`, `sse`, and `ws` servers, it applies to `url`, `headers`, and `headersHelper`. Your stdio server could use this:

```json
"command": "${CLAUDE_PLUGIN_ROOT}/servers/db-server",
"args": ["--config", "${CLAUDE_PLUGIN_ROOT}/config.json"]
```